`city-search`, one of six components in the Amadeus Travel Builder plugin for Claude, is for writing application code that calls the Amadeus Travel Builder APIs to match a typed city keyword to cities. The search can optionally be scoped to a country. Matched cities come with their coordinates, and with their IATA city code when they have one.